**If I put real effort into writing skills for Claude, am I locked into a proprietary format?**

No. Skills in Claude follow the Agent Skills specification, an open standard published at agentskills.io/specification. A skill is a directory of instructions, scripts, and resources with a `SKILL.md` file that says when it activates and what to do, and one you write for Claude also works in other tools.

The condition is adoption: portability extends to tools that adopt the Agent Skills specification, so check that the tool you have in mind does.